**My Claude Code channel server only listens on 127.0.0.1, so nothing untrusted can talk to it. I can skip request checks, right?**

That's only partly true. Binding to `127.0.0.1` does stop other machines from reaching the port. A web page open in a browser on your own machine can still reach it, though. Because a channel is an MCP server that pushes events into a Claude Code session, a request from such a page could put text in front of Claude.

Make `Host` and `Origin` checks the first thing in your HTTP handler: refuse a request whose `Host` isn't local or that carries an `Origin` header. Also refuse non-POST requests before anything is forwarded to Claude. Channels are in research preview, and on Team and Enterprise the organization must explicitly enable them.